While reviewing last year's usage, Hannah notices that an engineer who left five months ago still has spending totals in the Claude apps gateway's database, but his email and display name are gone. She suspects a data loss bug.

This is the intended effect of `identity_retention_days`, an optional field in the `admin` block of `gateway.yaml`. It is the time to live, counted from when a developer was last seen, for `principal_emails` rows. Those rows hold each developer's email, display name and groups, which are personally identifiable information (PII). The default is `90` days.

```yaml
admin:
  identity_retention_days: 90
```

The window is deliberately shorter than the one for spend, which `spend_retention_months` sets to `13` months by default. A deprovisioned identity therefore ages out while its `spend` counters remain, which matches what Hannah found.